A freelance developer named Tomás has a configuration file full of identifiers from a client's agent project on Amazon Bedrock. He needs to fetch the record for the container that holds the agent's memories, but he isn't sure which identifier belongs in the URL.

The prefix answers his question. In Claude Managed Agents, such a container is a memory store, and its ID starts with `memstore_`. The beta Retrieve a Memory Store endpoint on Amazon Bedrock has exactly one path parameter, `memory_store_id`, a string holding the ID of the store to retrieve. With an ID such as `memstore_01Wf3kQ8tZxB2mVr7HcJ4aNd`, the request line becomes:

```
GET /anthropic/v1/memory_stores/memstore_01Wf3kQ8tZxB2mVr7HcJ4aNd
```

Tomás picks the value in his file that begins with `memstore_` and places it, prefix included, at the end of the path.